`.asResponse()` exists only on an `APIPromise`, the promise that most Anthropic TypeScript SDK methods return, and it yields the raw `fetch()` `Response`. Some helpers return something else, so the method can't be called on them. `client.messages.stream()` is one example, and the beta helper `client.beta.messages.toolRunner()` is another. Each has a substitute for reading response headers. On the stream that `client.messages.stream()` creates, call `.withResponse()`. With `client.beta.messages.toolRunner()`, use SDK middleware.